Two separate approvals stand between an organization's members and Claude's ability to act in Microsoft 365. Consent to the updated permission set has to be given by a Microsoft Entra administrator, and an admin has to enable the tools for the organization. One approval alone is not enough. This requirement applies to the write tools in the Microsoft 365 connector for Claude, offered on Team and Enterprise accounts.